**Timeline: Claude Code 2.1.33 to 2.1.46, models, platforms and hardening**

Claude Code is Anthropic's agentic coding tool, used in the terminal, in an IDE or by tagging @claude on GitHub. Its changelog records the following steps across this run of versions.

**2.1.33.** The VS Code extension gained support for remote sessions, so OAuth users could browse and resume sessions from claude.ai. Its session picker began showing the git branch and message count, and it became searchable by branch name.

**2.1.36.** Fast mode became available for Opus 4.6.

**2.1.38.** Two protective changes shipped. Heredoc delimiter parsing was improved to prevent command smuggling, and writes to the `.claude/skills` directory were blocked in sandbox mode.

**2.1.41.** Three CLI subcommands for authentication arrived:

```bash
claude auth login
claude auth status
claude auth logout
```

This version also brought native binary support for Windows ARM64 (win32-arm64) and a guard against launching Claude Code inside another Claude Code session. For observability, it added a `speed` attribute to OTel events and trace spans, giving visibility into the fast mode that Opus 4.6 had received in 2.1.36.

**2.1.45.** Support for Claude Sonnet 4.6 was added.

**2.1.46.** Claude Code gained support for using claude.ai MCP connectors.